Tomás maintains a document-search tool for a law library, and most of his week goes to glue code. LangChain handles the model calls, pandas reshapes the data, and a vector database stores the embeddings. He wonders whether the pieces could live in one place. According to the listing for the Pixeltable plugin in the Claude marketplace, they can: instead of stitching together LangChain, pandas and vector databases, a developer works with a single unified system. The mechanism that the listing describes is the computed column, a column whose values are derived automatically. Inserting a row triggers the entire computed-column pipeline. For Tomás, that would mean adding a new document as a row in a Pixeltable table, with the steps he defined as computed columns running on it automatically.